Draft dashboards in a Claude chat, which are never saved back to Sisense, are served by nine tools. Two are `loadDashboard` and `createDashboard`. Three concern widgets: `addDashboardWidgets`, `removeDashboardWidgets` and `replaceDashboardWidgets`. The remaining four are `addDashboardFilters`, `addDashboardNarration`, `updateDashboardTitle` and `updateDashboardRowHeight`. These make up the dashboard tools of the Sisense MCP connector, which links Claude to Sisense analytics.